**Q: Every Messages API call has to carry the entire conversation history, right? And if a long reply stops partway, I start over?**

Both beliefs have a feature that answers them.

Message threads let you send only the new messages on each Messages API request. They give long-running agents a faster time to first token, and the benefit shows especially in long conversations.

Resumable Messages handles the second case. It continues a long response from the point where it stopped, using a resumption token, so the reply picks up rather than restarting.

The names are easy to mix up: message threads concern what you send on each request, while Resumable Messages concerns carrying on a single long response from Claude.